**Is this a bug? I deleted a session through the API on self-hosted Claude Managed Agents, but its traces still show up in our tracing backend.**

That's expected. The API delete removes the session and its history from your database, and it doesn't reach copies elsewhere. Exported traces are one such copy. Exported logs, database backups, and anything that the agent wrote to a memory store are also left as they were.

How long those traces remain is determined by your collector and tracing backend, not by the Managed Agents server, which stores no traces itself. If you want them gone, remove them in the system that holds them.